An onboarding tool at a furniture-design studio on Claude Enterprise looks up a staff directory entry for every row in its usage data, then invites light users to training. After the move from the legacy `user_usage_report` to a query grouped by identity, several rows match nobody and one has no identity at all.

In the Usage and Cost Analytics API (beta), grouping by `actor` includes more than people. Without a filter, results also contain non-user identities and an `actor: null` row that holds unattributed usage.

The equivalent of the per-user reports `user_usage_report` and `user_cost_report` pairs the grouping with a filter:

```
group_by[]=actor&actor_types[]=user_actor
```

Sent to `/v1/organizations/analytics/usage` or `/v1/organizations/analytics/cost` with `anthropic-beta: analytics-usage-cost-2026-08-24`, this returns one row per user. In the Python SDK the arguments are `group_by=["actor"]` and `actor_types=["user_actor"]`.